**The `if not date_format:` check**

`if not date_format:` is the validation check in `get_current_datetime`, an example Python tool function that Claude on Google Cloud's Vertex AI can call for the current time. It ensures that the function doesn't try to format a date with an empty string. The Claude Academy course that presents it notes that Claude rarely makes this mistake, but the clear error message helps Claude understand what went wrong and how to fix it.

```python
def get_current_datetime(date_format="%Y-%m-%d %H:%M:%S"):
    if not date_format:
        raise ValueError("date_format cannot be empty")
    return datetime.now().strftime(date_format)
```